**Questions that no single document can answer**

"Which locations are connected to people who flew on Apollo 11?" combines who flew on the mission with where those people are connected, and those two facts may never co-occur in one document. Answering requires linking them in sequence. A knowledge graph built with Claude exists to make that linking possible, and the Claude Cookbook's knowledge graph construction guide treats it as the reward for the whole pipeline. The name for it is multi-hop reasoning.